Claude gets full conversational context in a multi-turn Messages API conversation from what the API user sends with each exchange. That includes the system prompt, the tools, and the earlier messages. It also includes the encrypted records of the reasoning Claude produced on previous turns, which the API returned earlier. Those records are the thinking blocks, and an API integration passes them back every time it continues the conversation.